Keeping every thinking block in a single, complete history protects Claude's earlier reasoning when different models take turns. Two tempting designs should be avoided: stripping thinking before the handoff, and maintaining one transcript for each model. Code that removes thinking is the only thing that makes a switch lose reasoning for good. Moving from `claude-fable-5-1` to `claude-opus-5-5`, for example, calls for the new model ID and the same full conversation. That is how a model switch works under preserved thinking in the Claude API.